To have a conversation inside a Claude project that ignores both what the project remembers and what Claude remembers about you generally, start a new chat in the project and turn off "Memory" from the "+" menu before sending anything. That one control covers both kinds of memory for the chat. If you plan to talk rather than type, switch it off before tapping the voice button, since the setting can't be changed after a chat has started.